**I'm new to the Claude Messages API and I noticed a `caller` field on the tool use blocks for the `computer` toolset. I assumed it identifies my application as the one making the request. Is that right?**

No, it does not identify your application. The `caller` field, whose type is `ToolUseCaller`, states which party invoked the tool call. There are two possibilities: the model made the call directly, or a server tool made it on the model's behalf. The field appears on blocks such as `ComputerKeyToolUseBlock` for key presses and `ComputerDoubleClickToolUseBlock` for double-clicks, next to `type`, `id`, `input`, `name` and `toolset_name`. Reading it tells you whether a given mouse or keyboard action came straight from the model or through a server tool.